PowerPoint (By Anthropic) is not affiliated with or endorsed by Microsoft Corporation, according to its listing in the Claude marketplace. The extension carries the PowerPoint name and lets Claude control Microsoft PowerPoint on macOS through AppleScript automation, but the listing's disclaimer rules out two relationships with Microsoft Corporation: affiliation and endorsement. Its title attributes the extension to Anthropic.